**What goes into the first thread after a threadless stretch?**

Say a Claude Messages API agent left its message thread (beta, `message-threads-2026-08-12`) because compaction under `compact_20260112` occurred while an async tool call was running. Since then it has sent full conversations without `thread`. The new thread will not include the earlier messages that were kept during this stretch. It starts from a single item, and the agent waits for it: a later `compaction` block that has a summary, with no call running at that point.